**Q: Is Claude Fable 5.1 allowed to rephrase a user's search terms under Anthropic's search nudge, or must it copy them literally?**

Both happen. The nudge is a system prompt instruction for Claude Fable 5.1, which at `low` effort is less likely than Claude Fable 5 to call a search or retrieval tool. It asks the model to search before answering and to keep the name exactly as the user typed it in at least one query. Reformulated queries are welcome alongside that one. The first sentence of the nudge sets the rule:

```text
When a query centers on a name you do not confidently recognize, or recognize from a fast-moving area like AI models and developer tools where the landscape shifts within months, the name itself is the thing to verify: search before answering, and include the name as the user wrote it in at least one query alongside any reformulations.
```